Suppose an application sends screenshots along with a long written report and wants a written analysis back. That pattern, text and images in and text out, matches the input and output types of Claude Sonnet 5. For sizing such a job, two numbers apply to this model: the context window holds 1M tokens, and a synchronous Messages API response tops out at 128K tokens of output.